**Smallest valid reply to a tool call?**

For a successful client tool call in the Claude API, send a `user` message with one `tool_result` block. It has a `type`, the `tool_use_id` copied from the `id` of Claude's `tool_use` block, and the output as a string:

```json
{"role": "user", "content": [{"type": "tool_result", "tool_use_id": "toolu_01A09q90qw90lq917835lq9", "content": "15 degrees"}]}
```

You can go smaller still. The block's `content` field is optional, so a tool with nothing to report can be answered with a block of two fields, placed in the same kind of `user` message:

```json
{"type": "tool_result", "tool_use_id": "toolu_01A09q90qw90lq917835lq9"}
```

The block itself can't be dropped, since each `tool_use` block gets a `tool_result`. Results for computer use and browser use member tools need one more field, the `toolset_name` echoed from the call.